Under the audience rule of the Claude for Manufacturing plugin, a commercial rate's value may never appear in a customer-facing artifact, the readable setup summary, the config profile page, the gaps list, sample data, or logs. The setup summary and the config profile page still report on each rate, but only its state, who gave it and the date. The plugin's own example line reads *"labor rate: confirmed, given by Pat Doyle on 2026-10-02"*, with no figure attached.